**Beta and research preview features under CMEK: a study passage**

A beta label on a Claude Platform feature does not say whether customer-managed encryption keys (CMEK) protect its data. Coverage is stated feature by feature, and a beta or research preview feature with no stated coverage might not be covered. The list of features that CMEK turns off or changes is also not exhaustive, and Anthropic asks teams to review it together before setup. The pre-release features with stated coverage fall into four patterns.

**Covered, with one exception.** Claude Managed Agents (beta) data is encrypted with the customer's key. That includes agent configurations, environments, webhooks, sessions and their events, memory stores (beta) with their memories and memory versions, and dreams (research preview). Vault credential values, such as OAuth tokens and client secrets, are the exception. They stay under Anthropic's key, are write-only, and never appear in API responses.

**Covered at rest.** MCP connector (beta), advisor tool (beta), and context management (beta) have their at-rest tool data encrypted with the customer's key. They share this treatment with web search, web fetch, code execution, bash, text editor, structured outputs, computer use, and browser use.

**Split by field.** Organization webhooks (beta) put endpoint names, descriptions, and signing secrets under the customer's key if the Default Workspace uses one. Endpoint URLs, event types, and every other field use Anthropic's key.

**A condition for attaching a key.** Enterprise Frontier Safeguards (beta) plays a different role. A key can be attached only to a workspace that uses it or to a workspace with **Standard data retention** (30 days), which is how CMEK interacts with zero data retention (ZDR).